**Configure, Next, Edit and Save: the buttons in Inference hooks endpoint setup**

**Configure**, on the Inference hooks settings page for Claude Enterprise, opens the **Set up endpoint** dialog box, which at first asks only for an `https://` **Endpoint URL**. **Next** saves that URL and brings up the signing secret, which must be stored then. A second **Next** reopens the endpoint dialog box with **Custom request headers** and **Test connection** added. **Save** stores any headers entered there. Once an endpoint exists, the **Configure** button reads **Edit** instead.